The versioning policy of the Claude API separates what is preserved from what may grow. For any given version (the date sent in the `anthropic-version` header), Anthropic keeps existing input parameters and existing output parameters in place. Growth is still permitted inside that version: Anthropic may introduce additional optional inputs, and it may add values to the output. The promise is conditional and general rather than absolute. Usage that follows the API reference as documented will generally not be broken.